**Object-valued settings in the Anthropic Terraform provider**

Since version 0.2.0 (2026-12-15), the Anthropic Terraform provider represents a group of former string attributes as objects, such as `effort = { high = {} }`. The affected attributes fall into three groups.

The first group is writable. `anthropic_beta_agent` and `anthropic_beta_bedrock_agent` changed `model.effort`, every `permission_policy`, and `user_input` under `web_fetch.url_sources`; `anthropic_beta_agent` also changed `inline_agents` under `multiagent`. The Claude Tag types `anthropic_beta_claude_tag_slack_channel` and `anthropic_beta_claude_tag_slack_workspace` changed `settings.guest_policy` and `settings.reply_mode`, and `anthropic_compliance_settings` changed `state`.

The second group is read-only, so only expressions that read it need editing: `paused_reason.error.error` on `anthropic_beta_deployment`, `state.disabled.reason` on `anthropic_beta_telemetry_destination`, and `attachment` on `anthropic_external_key`.

Data sources form the third group. They changed the same attributes where they have them, along with others such as `limits.source` on `anthropic_workspace_rate_limits` and `source` on `anthropic_rbac_role`, `anthropic_rbac_roles`, `anthropic_beta_rbac_role` and `anthropic_beta_rbac_roles`.

An expression that reads any of these values has to be rewritten when upgrading from 0.1.0:

```hcl
# before
model.effort == "high"
# after
model.effort.high != null
```

Leaving such a comparison unedited raises no error in `validate` or `plan`. The test `model.effort == "high"` evaluates to `false` every time, and `model.effort != "low"` evaluates to `true` every time. The line `count = model.effort == "high" ? 1 : 0` therefore plans to destroy the resource it is on, which is the reason to read the first plan before applying it. The effect also crosses configurations: an output that passes one of these values on has a new type, visible to any configuration that reads it through `terraform_remote_state`.